Lena runs DevOps for a weather-data company. Her provisioning job shells out to curl from inside a TypeScript program to create, edit and retire entries under `/v1/organizations/service_accounts`, then parses the output by hand.

The Anthropic TypeScript SDK wraps these endpoints in the beta resource `client.beta.organization.serviceAccounts`, which manages an organization's service accounts. Four methods return a `BetaServiceAccount`: `create` (POST /v1/organizations/service_accounts), `retrieve` (GET /v1/organizations/service_accounts/{service_account_id}), `update` (POST on that same path) and `archive` (POST on that path plus `/archive`). The fifth, `list`, sends GET /v1/organizations/service_accounts and returns a `BetaServiceAccountsPageCursor`.

```ts
const accounts = client.beta.organization.serviceAccounts;
await accounts.create({ ...params });
await accounts.retrieve(serviceAccountID, { ...params });
await accounts.update(serviceAccountID, { ...params });
await accounts.archive(serviceAccountID, { ...params });
await accounts.list({ ...params });
```

Each `params` stands for that request's own parameters; `client` is the SDK client.